Seeding a Claude Managed Agents (beta) session with many files can fail in two distinct ways, and the status code tells them apart. Three messages that each carry 40 documents sourced from files add up to 120, which exceeds the limit of 100 for the entire list, so the create call gets a 400. A request body that tops 32 MB gets a 413. The first limit counts file-sourced `document` content blocks in `initial_events`; the second measures the body of the create request.